**Where reasoning lands in a usage chart**

For a pet-insurance claims helper, a developer is drawing a stacked bar chart with three segments: input, output and reasoning. The bars come out taller than the logged totals.

The chart counts reasoning twice. In Claude API usage, thinking tokens are included in `output_tokens`, so `output_tokens_details.thinking_tokens` should be drawn as a slice of the output segment. One run of Anthropic's inventory-agent example on Claude Opus 5.5 shows how to read the numbers. The first turn had 595 output tokens, 99 of them for thinking, and the second had 733, with 148 for thinking. The output totals are 595 and 733, with nothing to add.

Thinking also appears in a second place. A tool loop sends each response back whole, so the thinking returns as input on later requests in the conversation.